Luca fixed a bug so that Anthropic's Rust SDK now returns a different kind of error. Most of his diff is test code, so he labelled his changelog entry `test`, and CI failed the pull request.

In the anthropic-sdk-rust `CLAUDE.md`, an entry's type is one of `feat`, `fix`, `perf`, `revert`, `chore`, `docs`, `style`, `refactor` and `build`. The types `test` and `ci` are hidden commit types, so CI fails a PR whose entry has one, with or without a `!`.

The label was also wrong for the change itself. A change that users will notice gets a changelog note, even when it fixes a bug, so it must not have a hidden type. A different error type is one such change, and rejecting input that used to be accepted is another. Luca changes the entry's type to `fix`.